**Version pin for `@modelcontextprotocol/server-filesystem`**

`@modelcontextprotocol/server-filesystem` is the package of the Model Context Protocol (MCP) Filesystem Server. In Claude Desktop's `claude_desktop_config.json` it should always carry an exact version, known as a pin:

```json
"args": [
  "-y",
  "@modelcontextprotocol/server-filesystem@2.4.1",
  "/Users/username/Desktop"
]
```

Here the pin is `2.4.1`. Check the package's npm page for the current version, and update the pin when a security fix is released. The pin doesn't cover the package's dependencies.